**Ruling out the pricier speed setting**

Ingrid runs a small translation-software business and watches her Claude Code spending closely. Last month she left the costlier high-speed option on by accident, and since then she has kept a sticky note on her monitor reminding her to check it.

The option is fast mode, which gives up to 2.5x faster responses on supported models for a higher cost per token. It is easy to forget, because on the Anthropic API fast mode turned on in an interactive session persists across sessions by default on a supported model.

An environment variable replaces the sticky note. Setting `CLAUDE_CODE_DISABLE_FAST_MODE=1` disables fast mode in Claude Code entirely:

```bash
export CLAUDE_CODE_DISABLE_FAST_MODE=1
```

With the variable set in the environment where she starts Claude Code, Ingrid's work runs at standard speed, which suits cost-sensitive workloads better.